**Reading a model comparison table: effort, unit and run count**

A row in one of Anthropic's Claude model comparisons carries more than a score. Three details decide what it can tell you.

The first is effort, the setting for how much a model thinks. "Default" names different levels for different models. Claude Sonnet 5.5 and Claude Fable 5.1 default to `high`, Claude Opus 5.5 and Claude Haiku 5.5 default to `medium`, and Claude Fable 5.2 defaults to `high` on the Messages API.

Consider four rows from Anthropic's SWE-bench Pro subset, whose scores cannot be compared with the public leaderboard:

| Model | Effort | Solved | USD per solved task |
| --- | --- | --- | --- |
| Sonnet 5.5 | `high` (default) | 87.6% | $0.11 |
| Opus 5.5 | `low` | 87.4% | $0.12 |
| Opus 5.5 | `medium` (default) | 92.8% | $0.22 |
| Fable 5.1 | `high` (default) | 92.3% | $1.19 |

The top pair ties within run-to-run noise. Every Opus 5.5 token price, cache reads included, is double Sonnet 5.5's, yet the cost per solved task is only about 7% higher, so a stronger model at lower effort belongs among your candidates. The bottom pair also ties, with Opus 5.5 at about a fifth of the cost. Both of those models largely saturate the subset.

The second detail is the cost unit. Anthropic's internal agentic-coding benchmark reports cost per attempt rather than per solved task: Opus 5.5 at `medium` scored 86.6% for $0.84 USD per attempt, and Fable 5.2 at `medium` scored 88.9% for $1.34 USD.

The third is how many runs back the number. The 92.3% for Fable 5.1 and the 88.9% for Fable 5.2 each come from a single run.